When an interface supplied by a Model Context Protocol (MCP) server initiates a tool call, the host application displaying it is allowed to demand the user's explicit approval. The safeguard addresses the risk of hosting interactive content from servers that may be untrusted. In SEP-1865 (created 2025-11-21, a Final proposal retained as a historical record), which defined MCP Apps, this mitigation for UI-initiated tool calls is listed under the name user consent.